**User clicks Continue with Claude on my connector. How do I learn who they are?**

You ask. The request that Claude sends to your authorization server is after access to the person's account with you; identifying the person takes a second, separate request that you send yourself. This sign-in request goes to `auth.claude.com` and asks who the person is. The person approves it on Claude's approval page.

The two requests are nested. Claude's request arrives first, and your sign-in request runs inside it, so your server is on the receiving end of one request and the sending end of the other. Sign-up from a connector is part of signing in with Claude, a Beta Service whose endpoints and parameters can change during the beta.